For an hour or less of study on subagents or agent skills, Claude Academy has one introductory course for each topic under "Learn the products". The catalog lists both with no completion badge and no quiz, so their entries give only lessons and duration. The 45 min course with 4 lessons is "Introduction to subagents", while the 1 hr course with 6 lessons is "Introduction to agent skills".